**Reading the negative conditions in the EFS transcripts and review roles**

Four condition operators in the Amazon S3 Terraform setup file for Enterprise Frontier Safeguards (EFS) are easy to read backwards.

```hcl
Null            = { "s3:if-none-match" = "false" }
StringNotEquals = { "aws:SourceIdentity" = "anthropic-efs-review-removal" }
ArnNotLike      = { "aws:PrincipalArn" = local.pathed_roles }
ArnNotEquals    = { "aws:PrincipalArn" = each.value.removal_callers }
```

**`Null` set to `"false"`** makes the `If-None-Match` header mandatory, so S3 rejects a write onto a taken name. Transcript writes, the transcripts setup probe, `review-summaries/*` and `review-notices/*` have it. Writes to `review-cases/*` do not.

**`StringNotEquals`** keeps removal sessions out of ordinary review work: writing, reading and listing `review-cases/*`, reading and listing `review-responses/*`, and creating summaries and notices, which the role cannot fetch with `s3:GetObject`.

**`ArnNotLike`** sits in both Allow statements of the trust policy and shuts out roles under a path. In the `sts:AssumeRole` statement it joins four positive tests on a caller from Anthropic's AWS account: `aws:PrincipalOrgID`, `sts:ExternalId`, an allowed `sts:SourceIdentity` and the role's own caller ARN pattern. In `AnthropicRolesNameTheirPurpose`, which allows `sts:SetSourceIdentity`, the same tests apply except the external ID, which is absent.

**`ArnNotEquals`** belongs to a Deny, `OnlyNamedRolesMayRemove`. It is paired with a match on the role's removal identity, so a principal that is missing from the named removal callers cannot assume the role under that identity, even when it meets every Allow condition.